An agent that exposes hundreds of operations as tools, each with inputs that must match its schema, should count them before calling Claude Sonnet 5.6 or Claude Opus 5.6. A set of 200 such tools fits in one request, while a set of 300 goes past the limit, which is 256. What the Claude API counts here are tools marked `strict: true`, the setting for strict tool use within structured outputs.